Kwame maintains the inventory system of a bicycle shop chain. To let an AI application see stock levels, he has begun inventing his own JSON message format, with home-made rules for what each field means.

The Model Context Protocol (MCP) already defines this. Its data layer protocol sets the schema and semantics of the exchange between an MCP server, the program that provides context, and an MCP client, the component that obtains that context for the AI application. It also lays out the ways a developer can share context from server to client, through primitives such as tools, resources and prompts.

The RPC protocol underneath is JSON-RPC 2.0, so Kwame has no message envelope to design. He builds an MCP server for the inventory, picks the primitives that suit his data, and can use an MCP SDK for his language, since the SDKs abstract away many of these concerns.